**Tagged request counts, plugin IDs and Bedrock callers in Rust**

Seeing how many tagged requests each user made in the analytics users report, or identifying plugins by ID in organization plugin analytics, became possible from Rust on 2026-12-16. For Amazon Bedrock, caller types for an IAM user and for a root user were introduced at the same time. The release of the Anthropic SDK for Rust that brought these additions was version 0.2.0.